**Q: What onboarding and support come with Claude for Financial Services? I'd guessed support ends once setup is done.**

Support continues past setup. Claude for Financial Services includes training and support designed for financial professionals, in four parts. There is a six-week implementation program with FSI-specific training. You get technical setup assistance for MCP server configuration, where MCP is Model Context Protocol, used by the connectors that link Claude to financial data providers. Best practices guidance covers financial analysis workflows. Finally, ongoing support handles integration management and optimization. Questions about the product go to Anthropic's Sales team.